The code execution tool in the Claude API isn't used for every prompt. With the tool in the request, a supported model such as `claude-opus-5-6` answers directly for simple arithmetic, well-known math facts, simple unit conversions or translations, and factual, conversational, or creative requests. For a borderline request where you want code to run, ask for it explicitly, for example by writing "run code to verify this."